**Unpacking someone else's archive in a cloud sandbox**

Suppose a partner sends an archive and your agent, running in a Claude Managed Agents (beta) cloud environment, opens one file inside it. Instructions can arrive with that read, because the environment may load certain files from the same directory and from each directory above it, up to the sandbox's working directory. Those files are named `CLAUDE.md` and `AGENTS.md`. Handle the archive as untrusted input, and do the same for repositories and packages that outsiders can write. To stop the loading entirely, your only option is to turn off the `read` tool.